**Q: Getting "SyntaxError: redeclaration of non-configurable global property" in my Zoom App. I load the SDK with a script tag. Why?**

Check whether your code declares `let zoomSdk`. When the Zoom Apps SDK is loaded from the CDN script `https://appssdk.zoom.us/sdk.js`, it defines `window.zoomSdk` globally, and declaring that name again causes exactly this error. The fix given by the zoom-apps-sdk skill in the Zoom plugin for Claude is to pick a different variable name:

```javascript
let sdk = window.zoomSdk;
```

After that, call `sdk.config()` through the new name. The conflict affects only the CDN approach. With npm, `import zoomSdk from '@zoom/appssdk'` creates a module-scoped variable, so nothing clashes.